The Claude Skills API let Box take document creation in the Box Agent from concept to a customer-facing capability in weeks, about a month in total, according to Anthropic's Box case study. Box used the API instead of building document generation in-house and saved months of development time as a result. The case study adds that the time Box did not spend on infrastructure went into making the agent actively useful inside the enterprise.